Keeping agents on a fixed set of sites and keeping them away from a few sites are separate choices for the web tools (`web_search` and `web_fetch`) of a self-hosted Claude Managed Agents server, and an operator makes only one of them. For the fixed set, list the domains in `web_tools.allowed_domains` (`CMA_WEB_TOOLS__ALLOWED_DOMAINS`). For the exclusions, list them in `web_tools.blocked_domains` (`CMA_WEB_TOOLS__BLOCKED_DOMAINS`). Don't set the pair together. Both are unset until the operator supplies a value.